**Prompt cache duration changes: direction matters**

Prompt cache duration on the Claude Messages API is 5 minutes or 1 hour, and changing it mid-conversation costs differently in each direction. Anthropic tested this on October 21, 2026, on Claude Fable 5.1, Claude Opus 5.5, Claude Sonnet 5.5 and Claude Haiku 5.5. Going from 1 hour to 5 minutes, the request read everything and wrote just its new turn in 12 of 12 trials. Going from 5 minutes to 1 hour, the first request that added a turn read nothing and wrote the whole prompt at the 1-hour price in 55 of 55.